A rubric, in Claude Managed Agents outcomes, is what the harness grades each iteration against. A text rubric can simply be a Markdown list in which every line is a checkable criterion. The starter below, a Python string for a competitor-pricing report, is meant to be tuned, and it is passed as `"rubric": {"type": "text", "content": STARTER_RUBRIC}` in a `user.define_outcome` event.

```python
STARTER_RUBRIC = """# Report rubric - starter, tune the criteria
- Output is a single `report.md` in /mnt/session/outputs/
- Every claim cites a source URL
- Includes a summary table with one row per competitor
- Prices are current as of the run date and each row says where it was read from
- No placeholder text, TODOs, or empty sections remain
"""
```